**Avoiding overstated costs for early refusals**

A cost script that prices every reported token may overstate spending on Claude API requests retried through server-side fallback (beta). The reason is that declined attempts list their tokens in both cases, billed and unbilled. For a model that refused before writing anything, the deciding factor is whether its category is among the billed categories. The script can find that category on the `fallback` block following the attempt, in the field `trigger.category`.